**Coding product on Claude Opus 4.8. I want strong results without wasting tokens. What should I change?**

Three changes help maximize performance and token efficiency together in a coding product built on Claude Opus 4.8:

1. Set effort to `xhigh` or `high`. Effort is the Claude API parameter that trades intelligence against token spend.
2. Add autonomous features, for example an auto mode, so the agent can keep working by itself.
3. Cut down the number of human interactions that your users must provide.

The second and third points address the same behavior: Claude Opus 4.8 tends to use more tokens in interactive sessions, mainly because it reasons more after user turns. A design that needs fewer of those turns limits that extra usage.